A farm-tech developer wrote a small wrapper that starts her crop-disease advisor's eval, sleeps, and polls until it ends. The eval takes around fifty minutes, and she wonders whether a simpler launch exists.

Within `/claude-api hillclimb`, Claude's round-by-round loop for improving an app against a fixed eval, the launch is one `Bash` call that runs the eval command itself. Two settings matter:

- `run_in_background: true`, which keeps the conversation free and yields a completion notification when the command exits.
- `timeout`, set to cover the whole run, normally at most 7200000 ms.

Leaving `timeout` out is risky for a fifty-minute eval, because a background command without one may be stopped after 30 minutes. The exception is a one-shot headless `-p` run, where the eval belongs in the foreground.